**Q: I assumed `description` on a sub-agent was just a label for people reading my code. Does the wording matter in the Agent SDK workshop?**

It matters, because its audience is the main agent. In Anthropic's Agent SDK workshop (anthropics/agent-sdk-workshop, Python), the `description` field of an `AgentDefinition` tells the main agent, also called the orchestrator, when to delegate to this sub-agent. Write it from the orchestrator's point of view, stating what the specialist does and when to call on it. The workshop's translator does both:

```python
description=(
    "Translates text between languages. Use when you need to "
    "present content in a different language than the source."
),
```

The "you" in that text is the orchestrator. Instructions aimed at the sub-agent itself belong in the separate `prompt` field.